**Comparison: two Claude-powered approaches to customer support**

Anthropic's guide "Building effective AI agents" describes two customer support deployments built on Claude: Intercom's Fin AI agent and Assembled's Assist platform. The guide presents Fin as automated support at scale and Assist as AI-enhanced coordination of human support. All figures below are as the guide reports them.

| | Intercom Fin | Assembled Assist |
|---|---|---|
| Focus | Automated support with human-quality responses | Resolving complex Tier 2+ issues rather than just deflecting simple queries |
| Headline result | Resolution rates of up to 86% | A 20% increase in customer satisfaction |
| Other results | 51% average resolution rate out of the box, before customization; response times down from 30 minutes to seconds | Lower support spend; over 50% fewer escalations; more than 30% more cases solved per hour |
| Reach | Over 25,000 customers; over 45 languages | Not stated in the guide |

Fin's two resolution figures describe different conditions. The 86% is an upper bound ("up to"), while the 51% is an average measured before a customer has customized the agent.

The two companies are also measured on different things. Intercom's numbers track how often the agent resolves a request and how quickly it answers. Assembled's track satisfaction, escalations, spend and cases solved per hour, in line with its emphasis on harder Tier 2+ problems.